The maintenance export specification in Anthropic's Claude for Manufacturing plugin is a file definition that the `onboarding` skill provides for handing to a plant's IT team. It applies where the plant's CMMS, its maintenance system, has no live connector. Three skills read the resulting export in place of a CMMS connector: `breakdown-diagnosis`, `daily-production-report` and `data-consolidate`.